**Two moments that call for a secret store test**

Test the secret manager of a self-hosted Claude Managed Agents server before it ever starts, and after every change to the access policy. The test belongs where the server runs and uses the server's environment: inside the server's container on Docker Compose, on the host itself for a host install, or in a Job that uses the server's service account on Kubernetes. The subcommand is `validate-store`. In the Compose container the binary path contains `linux_amd64`, or `linux_arm64` on Arm:

```bash
docker compose exec cma-server /opt/cma-server/bin/linux_arm64/cma-server validate-store -config /etc/cma-server/config.yaml
```